Claude Opus 5.5, running alone with no advisor model, was measured at four effort levels on Anthropic's internal agentic-coding benchmark of 370 repository tasks. Effort is a setting that trades cost for intelligence.

| Effort | Attempts solved | Cost per attempt |
| --- | --- | --- |
| `low` | 74.8% | $0.35 USD |
| `medium` (default) | 86.6% | $0.84 USD |
| `high` | 88.4% | $1.38 USD |
| `xhigh` | 91.1% | $4.11 USD |